**Q: I'm pretty new to building agents and I learn best by chatting with people. Is there some community where folks using the Claude Agent SDK hang out?**

Join the Claude Developers Discord at https://anthropic.com/discord. It connects you with other developers who are building with the Claude Agent SDK, Anthropic's library for programmatically creating AI agents with Claude Code's capabilities. On the Discord you can get help, share feedback, and discuss your projects with the community, which suits someone who learns through conversation.

One related route is useful to know: to report a bug or request a feature for the TypeScript SDK, file a GitHub issue in the `anthropics/claude-agent-sdk-typescript` repository.